**Q: Why is there no graph at the end of the "Using Haiku as a sub-agent" example output?**

The response ended before any plotting code appeared. In the sample run of that Claude Cookbook recipe (March 13, 2024), Claude Opus 5.5 was asked through the Python SDK to answer a question about Apple's net sales and to put matplotlib code inside `<code>` tags:

```python
response = client.messages.create(model="claude-opus-5-5", max_tokens=4096, messages=messages)
```

The generated text stopped partway through a table of contributors by product category, in the iPad row, with no `<code>` block before that point. The extraction step needs both `<code>` and `</code>` to return code, so it found none, printed "No matplotlib code found in the response." and produced no graph.